**Side-by-side comparison: who decides what Claude is used for?**

Offerings built on Claude fall into two classes when they come with Enterprise Frontier Safeguards (EFS) or, on certain models, zero data retention (ZDR). The table compares them. "End customers" are the customers of your own business.

| | Promptable | Non-promptable |
|---|---|---|
| Instructions and output | Both open-ended | One or both reliably limited |
| Who determines the use | End customers, who have close to general API access | Your product |
| Examples | Coding assistant | Meeting recap, shopping assistant, fraud check |

The examples differ in where the limit sits. Users of the coding assistant request anything and receive the code that Claude writes. The recap restricts the input side, since you write the instructions and people get a summary. The shopping assistant restricts the return side: people phrase requests freely but see only your listings. The fraud check restricts both, because a purchase leads to nothing more than "approved" or "declined."

The class controls which end customers you can serve and the number of user profiles you need.

**Promptable.** Every end customer has to be eligible for EFS when you first serve them with it, and ZDR eligibility works the same way. Standard data retention and human review remain available for serving the others.

**Non-promptable.** The rule depends on what you offer and where. With EFS on Claude Platform, the fraud check could serve end customers who aren't eligible, which the coding assistant could not do. For EFS on a cloud platform, Claude Platform on AWS included, start from the requirements for each kind of offering. For ZDR, ask your account team how the eligibility check applies.